**I use Claude Code from my browser and my phone. Where is the permission setting hiding?**

Start from the **+** button in the prompt box on both. On claude.ai/code, click **+** and select **Permission mode**. If that option isn't listed, use the mode dropdown in the prompt box.

In the Claude mobile app, tap **+** and then the **Permission** row. When that row isn't visible, tap the **More** row first.

The permission mode controls what Claude does without asking, and the choices depend on the session type. Cloud sessions offer Accept edits, Plan, and Auto. Remote Control sessions that you started yourself on your local machine offer Manual, Accept edits, Plan, and Auto. Bypass permissions can't be selected from the web or mobile app for either.